Before writing any agent logic, a developer on a veterinary clinic's scheduling app spent an afternoon sketching HTTP middleware. The plan was to stamp a beta header onto every request, on the assumption that Claude Managed Agents, being a beta feature, would need one added by hand.

That middleware is unnecessary with the Anthropic C# SDK. The Managed Agents methods are grouped under `client.Beta`, where `client` is the SDK's client object, and each of them adds its own beta header. Agents are handled by `client.Beta.Agents`, the environments they run in by `client.Beta.Environments`, and individual runs by `client.Beta.Sessions`.

```csharp
var session = await client.Beta.Sessions.Create(new()
{
    Agent = agent.ID,
    EnvironmentID = environment.ID,
});
```

Here `agent` and `environment` were created earlier. The call carries no header code, because going through `client.Beta` already takes care of it.